**I've got an API key in my environment, so I should be ready to edit a Claude Tag Bundle's repos, right?**

Only if it's the right kind of key. The Claude Tag API (beta, Claude Enterprise organizations only) has its own prerequisites, and managing a Bundle's GitHub repositories adds three more:

1. **An Enterprise Admin API key** in `ANTHROPIC_API_KEY`. Reading the repository lists takes the `read:claude_tag` scope, and changing them takes `write:claude_tag`.
2. **The Bundle's ID**, which starts with `capp_`, as in `capp_011CZkZjLP1cWxj5EtMmdgbq`.
3. **GitHub reach for anything you add.** Each repository that you add must be in a connected GitHub organization, where Claude's GitHub App reaches it.

Check the key's type and scopes first, then look up the Bundle ID.